`customize.toolbar.buttons` is where custom toolbar buttons are defined in the Zoom Meeting SDK's Component View, the web mode that embeds a meeting in a DOM element. It is an array passed through `client.init()`, and each entry is an object with three fields: `text`, `className` and an `onClick` handler. The Zoom plugin's Embed Meetings guide gives this example:

```javascript
customize: {
  toolbar: {
    buttons: [
      { text: 'Custom', className: 'CustomButton', onClick: () => console.log('Custom clicked') }
    ]
  }
}
```